The `managed-agents-secure` subcommand of Claude Code's bundled `claude-api` skill changes nothing when it runs. It checks a Claude Managed Agents (beta) agent against the guide "Secure your Managed Agents deployment", and its output is a report. That report names every setting that should change and gives a recommended value beside it. It also sets out the questions that only you can answer and states what the skill did not read. Invoke it as `/claude-api managed-agents-secure`, optionally adding the agent's ID, on a current version of Claude Code.